A Claude Code session can turn up knowledge about a codebase that later sessions would benefit from having. Capturing that knowledge in CLAUDE.md, the project memory file, is the job of a slash command described as "Update CLAUDE.md with learnings from this session". It directs Claude to look back over the session and add context that would make future Claude sessions more effective. The command is `/revise-claude-md`, and it ships in the claude-md-management plugin in Anthropic's claude-plugins-official GitHub repository.